Claude Code fills a different role at Delivery Hero from Herogen, the company's autonomous software delivery agent. Herogen is designed for autonomous task completion on existing code. Claude Code supports engineers in more exploratory work: building new projects from scratch, experimenting with design approaches, and developing features that benefit from back-and-forth between the developer and the model. Rodrigue Schäfer, Vice President of Platform, described the relationship as a "symbiosis between the engineer and the agent."